**Q: So if Claude finds ten candidate rollup rules for our TRES Finance org, each one gets previewed separately? That's how I read it, but I wanted to confirm.**

That's right: ten candidates mean ten preview calls and ten verdicts. In the validation gate of the `tres-rollup-rules` skill, from the TRES Finance plugin for Claude Code, Claude loads the checks of the `tres-rollup-review` skill once and then walks the candidates one at a time. Each candidate goes through the review's Check 1, which is one `subTransactionRollupRulePreview` call, and then Check 2 and Check 3. Claude records a verdict of PASS, DROP or FIX for each candidate, together with the exact sub-transaction and parent-transaction counts.